Diego's mobile backend has a client library that decodes its service token on launch. When he had Claude Code hide that token behind an ordinary placeholder, the library threw a parsing error, because the placeholder wasn't shaped like a JSON Web Token (JWT).

For this case, a `mask` entry in Claude Code's `sandbox.credentials.envVars` setting accepts `"decode": "jwt"`. Claude Code verifies that the whole value is a JWT and replaces it with a structurally valid fake token, which code inside the sandbox can still decode.

```json
{ "name": "SERVICE_JWT", "mode": "mask", "decode": "jwt" }
```

Diego should watch for one failure path: a value that doesn't verify as a JWT passes through unmasked, with a warning. The entry can't also carry `extract`, and it must sit in user or managed settings, because Claude Code drops `mask` entries from project and local files.